**No reasoning-token field for a library agent**

A public library's catalog-cleanup agent runs on Managed Agents and merges duplicate book records. Its developer wants to control how deeply it reasons about tricky editions and keeps hunting through the agent's configuration for somewhere to enter a number of reasoning tokens.

No such field exists. A developer-chosen thinking budget is the `budget_tokens` value of extended thinking, and only the Messages API accepts it. In Managed Agents, the control to reach for is effort, which is set on the agent's model.

What happens underneath depends on the model. With Claude 4.5 models, Managed Agents switches on manual thinking by itself, using a fixed budget that the developer can't alter. With newer models, it uses adaptive thinking. Even on the Messages API the budget is a deprecated setting, and Claude 4.7 and later models reject it with a 400 error.